# Projects in Claude Cowork: questions from Team and Enterprise owners

**What is a Cowork project?**
A project is a dedicated workspace in Claude Cowork for organizing tasks. Each one has its own files, links, instructions, and memory.

**Who can use projects?**
All Cowork users can use them.

**Can an owner stop members from creating projects?**
Not at this time. Projects have no separate admin controls, so a Team or Enterprise owner cannot restrict project creation at the organization level.

**Do projects work outside the desktop app?**
Projects are available wherever members use Cowork, with one exception. A project tied to a local folder supports Cowork sessions on desktop only, so a member can't run that project's Cowork sessions from the web or from Claude Mobile.

**Where is project data kept?**
The answer follows the type of session. On Team and Enterprise plans, Cowork runs in two places. In a local session, Claude's work runs on the user's computer, with code in an isolated virtual machine. In a session in the cloud, tasks run on Anthropic's infrastructure instead of the member's machine.

- For local sessions, project data is stored on the user's computer.
- For sessions in the cloud, projects are saved with the member's Claude account.

**Does every member have both kinds of session?**
That depends on a separate organization-wide toggle, "Run Cowork in the cloud," in **Organization settings > Cowork**. It is on by default on Team plans. On Enterprise plans it is off by default: an owner turns it on and then grants the Cowork in the cloud capability to a group with custom roles. Cowork in the cloud isn't available when the HIPAA configuration is applied to Claude Code (local mode) and Cowork (local mode).